Claude Tag read-only mode does not prevent people from widening Claude's access, because it allows some changes to Claude Tag Bundles, which give Claude access to things such as repositories. To catch some of those changes, have your pipeline (the scripts or Terraform configuration calling the Claude Tag API, in beta for Claude Enterprise organizations only) compare each Bundle's repositories, plugins, credentials, and domains with what it set.